**`setup.sh` and its first-deploy inputs**

`setup.sh`, the ECS Fargate provisioning script in the Claude apps gateway example bundle `examples/gateway/aws`, needs two inputs before the first deploy. Store the Okta OIDC client secret in AWS Secrets Manager, and create the ACM (AWS Certificate Manager) certificate. If either is missing, the script skips the ECS/ALB deploy, names the missing inputs, and prints the `create-secret` command. Create both and re-run it. When the script finishes, it prints the manual steps that remain.